Priya maintains a Node.js backend with dozens of routes for a classroom polling app that runs in Zoom. She doesn't want to edit each route by hand to add the security headers that Zoom's review requires.

The Zoom Apps security guide in the partner-built Zoom plugin (anthropics/knowledge-work-plugins) sets them once in Express with middleware, a function registered through `app.use` that sets the headers and then calls `next()` to pass the request along:

```javascript
app.use((req, res, next) => {
  res.setHeader('Strict-Transport-Security', 'max-age=31536000');
  res.setHeader('X-Content-Type-Options', 'nosniff');
  res.setHeader('Content-Security-Policy',
    "frame-ancestors 'self' zoom.us *.zoom.us"
  );
  res.setHeader('Referrer-Policy', 'same-origin');
  next();
});
```

This example calls `res.setHeader` for four headers. The guide's list of required headers also includes `X-Frame-Options: ALLOW-FROM zoom.us` for legacy frame control, which the example does not set.